**Briefing: what an asset-comps competitive map claims, and its limits**

A competitive map from the asset-comps skill (Anthropic's anthropics/life-sciences repository) sets one drug, the subject asset, against its competitors. Its template states its limits in four places.

*Date and status.* An "As of" line near the top gives the `researched_on` date from findings.json, the file of research findings. It describes the map as a research aid built from the cited sources and says that it isn't investment, medical or regulatory advice. When the indication was assumed and not given, this line says so.

*The Bottom line.* One or two short paragraphs, about 150 words in all, cover the asset's position, the two or three most direct threats and why, who reaches the market first and when, which patients remain open, and what would change the picture. Each statement rests on evidence further down. It is a reading of that evidence and not a recommendation to invest, license or prescribe.

*The timing column.* The Main rivals table shows stage in the indication (with region) and next milestone; efficacy on the endpoint that matters, with trial and population; safety; and dosing and route. Its last column marks each drug as ahead of, level with or behind the subject asset. That placement comes from `timeline` in findings.json and reflects development timing only, never efficacy or safety. "Not publicly available" appears in a cell only where findings.json says it.

*Gaps.* One flat list records what couldn't be found, verified or searched, plus anomaly flags that affect the reader. If something about the run limited how completely competitors were searched, the map names the registries, regions or kinds of source not covered and what the list may therefore miss.